**I've worked with plenty of REST APIs, so I assumed changing a work item's metadata would be a PATCH request. Is that how the Environments API does it?**

No, the method is `POST`. The Claude API's beta Environments API handles this through the Update Work Item endpoint, which takes the environment ID and the work item ID in its path:

```
POST /v1/environments/{environment_id}/work/{work_id}
```

Update Work Item changes the work item's metadata, and it applies the update with merge semantics. The same path also serves reads: a `GET` to `/v1/environments/{environment_id}/work/{work_id}` is Get Work Item, which retrieves detailed information about the item, while a `POST` to it updates the metadata.